**We alert whenever `updated_at` advances on a Claude Tag Slack workspace, assuming that someone edited a setting. Lately it fires and the settings look identical. Bug?**

That is expected behavior. In the Claude API's beta Claude Tag endpoints, `updated_at` is the time Claude Tag's record of the workspace last changed. It moves on every change to a setting, but it can also move when something that no response holds changes. A later value therefore means that you should read the workspace again, not that a setting changed. Compare the fresh `settings` with your saved copy before alerting.

The timestamp also has a blind spot: attaching or detaching a Bundle does not by itself move `updated_at`, so the field cannot be used to detect those events.